**Q: Surely I can tell generated code from hand-written code in anthropic-sdk-rust by which file it's in, or by a "do not edit" header at the top?**

Neither works. Most of the Anthropic SDK for Rust repository is generated from the OpenAPI spec, and hand-written code sits on top. Generated files carry no marker comment, and hand-written methods, imports and whole blocks sit inside many of them. As the repository's CLAUDE.md puts it, "a file's location doesn't tell you who owns a given line."

That CLAUDE.md also says its rules on generated code don't depend on the language, and that the SDKs for the Claude API in other languages carry the same text.